Two kinds of software could be linked to Claude through the partner-built connectors that Anthropic featured on July 14, 2025: remote services and local desktop applications. For the local desktop side, Anthropic named Figma, Socket, and Prisma as examples. For the remote side, it named Notion, Canva, and Stripe. These new connectors were highlighted in the same announcement that introduced the directory of tools for Claude, the Claude connectors directory.